**Can the fix wait for next week's maintenance window?**

A permissions change on Monday morning blocked writes to the bucket behind a car-parts catalog assistant. The team notices on Tuesday and considers two plans: repair it next week, or move the workspace off the bucket for now. Either plan can lose data.

With customer-owned storage in Enterprise Frontier Safeguards (EFS, in beta) on Claude Platform, Anthropic retries a write that fails. To avoid losing that data, restore the bucket within about 46 hours of the request and keep each workspace on it. For Monday morning's requests, that means by early Wednesday.

Anthropic stops retrying by about 72 hours after the request and then deletes the data. Nobody can recover it, and it doesn't go to Anthropic-managed storage. The team repairs the bucket on Tuesday and leaves the workspace attached.